**Running a canary**

The canary gate applies before any unattended or expensive eval pass in the `/claude-api hillclimb` loop for a Claude-powered app. One case is run, and its error and latency profile is set beside the profile from the baseline, the measurement of the app at its starting point. A degraded profile means the round is held. Going ahead would burn the round on a full pass under worse conditions.